The placeholder is the opaque string that a Claude Managed Agents sandbox holds in place of an `environment_variable` vault credential's secret. It is swapped for the real value at egress, after the request leaves the sandbox, and never inside it. Any client that validates the credential's format locally therefore inspects the placeholder. A CLI that checks whether its key starts with `sk-`, for example, may fail at startup, before it has made a single network call.